A regulatory affairs specialist at a device maker was sorting draft text into two piles: measurements of whether the device works, and handling of things that go wrong. In FDA-Clinical-Protocol-Template.md, supplied with the clinical-trial-protocol skill in Anthropic's anthropics/healthcare repository, both piles land in Section 8, Study Assessments and Procedures.

That section has four parts. 8.1 Efficacy Assessments takes the measures of whether the device works, and 8.2 Safety and Other Assessments takes the safety checks. 8.3 covers Adverse Events and Serious Adverse Events. 8.4 covers Unanticipated Problems, abbreviated UP, under its own heading apart from adverse events.

Section 8.4 is divided into 8.4.1 Definition of Unanticipated Problems (UP), 8.4.2 Unanticipated Problem Reporting, and 8.4.3 Reporting Unanticipated Problems to Participants. The specialist needs text for each, or a note that a part is not applicable.